Kwame switched off telemetry in VS Code's settings when he first installed the editor. To get Claude Code to match, he has been launching VS Code from a wrapper script that exports an extra variable, and he would like to delete that script.

The Claude Code extension for VS Code now follows the editor's choice. Version 2.1.311, dated October 26, 2026, changed the extension to start Claude Code sessions with `DISABLE_TELEMETRY` set while VS Code's telemetry setting is off. Those sessions send no usage metrics and no error reports. They also fetch no feature flags, a side effect he should keep in mind. The behavior applies to sessions the extension starts, and it holds while the VS Code setting stays off. On 2.1.311 or later, Kwame can leave the setting as it is and remove the wrapper.